**Q:** Is capitalization important for project tags in Usage and Cost Analytics API reports? People on our team type `Cost_Code` and `cost_code` interchangeably.

**A:** In the request, it matters for values and not for keys. Either spelling of the key works, but `CC-4410` and `cc-4410` are different values. The catch comes in the response: rows show the key as it's stored, which can differ from what you sent. Code that looks up `Cost_Code` in a row won't find a value stored under `cost_code`, so always read rows with the stored spelling. If you have an Enterprise Admin API key with the `read:project_tags` scope, you can list your tag keys as they're stored. Reports by project tag are in beta, with the header `analytics-usage-cost-2026-08-24`.